**Q: My role in our Claude members list is Admin. That means I can change the plugin publishing policy, right?**

No. The role labeled **Admin** doesn't include your organization's plugin settings. The **Publishing** setting, which governs whether members can publish plugins and skills to the organization and whether their requests need review, can be changed by Owners and Primary Owners on Team and Enterprise plans. Enterprise adds one more route: a member whose custom role includes managing the organization's libraries can change it too. That permission is the **Libraries** row in the roles editor at **Organization settings > Roles**. On Team, ask an Owner or Primary Owner to change **Publishing** under **Policy** in **Organization settings**.